**First page is 1, first block is 0**

A developer who stores PDF pages and custom content blocks in arrays has to treat Claude's citation numbers differently for each. A block range of 0 to 1 selects the first array element directly, because block indices, like character indices, are 0-indexed. A page range of 5 to 6 means page 5 as a reader counts it, because page numbers are 1-indexed, so a zero-based array needs 1 subtracted. In every case the second number is exclusive. The fields involved are `start_block_index`/`end_block_index`, `start_char_index`/`end_char_index` and `start_page_number`/`end_page_number` in Claude API citations.